**Leaving the next move to the lawyer**

So that the lawyer chooses what happens next, Claude is instructed to finish with a tree of options, on the principle "The tree is the output; the lawyer picks." Five branches serve as defaults: draft the X, escalate, get more facts, watch and wait, something else. Claude is not locked into them and should adapt the options to what was just produced. The tree comes from `## Outputs` in CLAUDE.md, and the instruction to close with it appears in related-skills-surfacer, a skill in the legal-builder-hub plugin of Anthropic's claude-for-legal repository.